Position in `messages` decides one of the names that a tool result gets when an application uses async tools on the Messages API with Claude Opus 4.8 or a newer model. Take a `run_tests` call with the ID `toolu_01`. The `tool_result` for `toolu_01` in the very next `user` message, saying that job 12 has started, is the call's first result. The block for `toolu_01` that arrives in a later message with the pass and fail counts is a late result, as is any further result for that same call after the first.